**Q: Can I grab the DNS verification record ahead of time, or does it only appear when I submit my Linked billing app?**

You can get it early. Open your app's page in the Claude Console and find the checklist, which has a **Prove your domain** step. There you can set the homepage and receive the DNS record before you publish anything. Doing so is worth it because publishing a Linked billing app, part of the Claude Platform OAuth beta, can require a record that proves you control the app's domain, and DNS changes can need as long as 48 hours to take effect. Start well before the date on which the app has to be live.